While an Enterprise Frontier Safeguards workspace policy names a piece of External Storage as allowed storage, the Claude API will not delete it. External Storage, in these beta endpoints, is a bucket that an organization has registered from its own cloud account. A request like the one below fails with HTTP 400 for as long as the policy lists the storage, and the error code is `external_storage_in_workspace_policy`.

```
DELETE /v1/organizations/external_storage/{external_storage_id}
```